A volunteer at a community radio station runs the Claude Code shortcut that Bongani built, sees the single word "failed", and gives up. Bongani wants to know what a useful failure message contains and which mishaps he should plan for.

According to the best practices in plugin-features-reference.md, from the command-development skill of Anthropic's plugin-dev plugin, a plugin command's error messages should explain what went wrong, suggest how to fix it and offer alternatives. Commands should also handle edge cases, and the reference lists four: missing files, invalid arguments, failed script execution and missing dependencies.

Its error handling example shows how to write such guidance into the command's prompt:

```markdown
If processing failed:
- Explain likely causes
- Provide troubleshooting steps
- Suggest alternative approaches
```

Bongani can take each of the four edge cases in turn and write what the command should say when it occurs.